Network egress settings determine how much internet access Claude has in the sandbox used by code execution and file creation. With network access, Claude can download and install packages from approved package managers (npm, PyPI and others) and reach resources needed for file creation and analysis. Network access is enabled on Free, Pro, Max and Ultra plans. Team plans default to package managers only, and Enterprise plans default to off. Team and Enterprise owners change this in Organization settings > Capabilities. Connectors and artifacts can still send data when egress is off.